**Q: I'm building an admin picker where people choose any channel in our Slack workspace. Can List Slack Channels in the Claude Tag API fill the dropdown?**

Not fully. Lists in the Claude Tag API, a beta for Claude Enterprise organizations only, contain just the channels and workspaces that are set up, meaning those with a settings record in Claude Tag. A channel with no record is absent from the results even though it exists in Slack. The complete channel list for a workspace lives in Slack, so fill the dropdown from there. List Slack Channels is still useful for marking which of those channels Claude Tag already has a record for.